# Troubleshooting: API keys and external keys in the Anthropic Python SDK

The Anthropic Python SDK has two separate key resources under `client.organization`, and their methods differ. Below, `client` is the SDK client and `**params` stands for keyword arguments.

**I can't find `create` or `delete` on `api_keys`.** Neither is listed. `client.organization.api_keys` has three methods. `retrieve(api_key_id)` sends GET /v1/organizations/api_keys/{api_key_id}, and `update(api_key_id, **params)` sends POST to that path; both return an `APIKey`. `list(**params)` sends GET /v1/organizations/api_keys and returns `SyncPage[APIKey]`.

**I saw a key `create` method somewhere.** The `client.organization.external_keys` resource has one. Its `create(**params)` posts to /v1/organizations/external_keys, while `retrieve(external_key_id)` and `update(external_key_id, **params)` use GET and POST on /v1/organizations/external_keys/{external_key_id}. All three return an `ExternalKey`. A `delete(external_key_id)` method exists as well, returning `ExternalKeyDeleteResponse`.

**My two key listings have different types.** That is expected. External keys are listed as `SyncPageCursor[ExternalKey]`, not as a `SyncPage`.

**I want to validate an external key.** Call `validate(external_key_id)`, which sends POST /v1/organizations/external_keys/{external_key_id}/validate. The result is an `ExternalKeyValidateResponse`, not an `ExternalKey`.

**I don't know what ID to pass to `organization.retrieve`.** Pass none. `client.organization.retrieve()` takes no arguments, calls GET /v1/organizations/me and returns an `OrganizationInfo`.

```python
def check_keys(client, external_key_id):
    info = client.organization.retrieve()             # OrganizationInfo
    api_keys = client.organization.api_keys.list()    # SyncPage[APIKey]
    result = client.organization.external_keys.validate(external_key_id)
    return info, api_keys, result
```